**Retry wrapper around a tool runner: build it inside or outside the loop?**

*I create the runner once with `client.beta.messages.tool_runner(..., stream=True)`, then retry `for stream in runner` on failure. Python SDK, Claude API. Sound design?*

Build it inside the retry loop. A tool runner that has been consumed cannot be iterated a second time, so every attempt after a streaming failure needs a new runner object:

```python
for attempt in range(3):
    runner = client.beta.messages.tool_runner(..., stream=True)
    try:
        for stream in runner:
            for event in stream:
                ...
        break
    except ValueError:
        continue
```

To keep earlier progress, start each new runner from a history that you mirrored during the previous iteration, including both the assistant turns and their matching `tool_result` user turns.